**Q: I built a little shopping list MCP App that renders in Claude. Can users save the list to their computer as a CSV?**

Yes. An MCP App can save a file, such as a CSV file or an image, to the user's device. Call `app.downloadFile` with the file's contents in the script of a view, which is one rendered instance of your app's UI in Claude. For a shopping list, the usual design is an export button: the user clicks it, Claude asks for confirmation, and the list is saved as a CSV file. The method requires `@modelcontextprotocol/ext-apps` 1.1.2 or later. Claude doesn't offer downloads everywhere a view can appear, so check `app.getHostCapabilities()?.downloadFile` after `app.connect()` resolves before you show the button.